A repository may define custom classifiers that run against its GitHub pull requests, yet the organization's AI security server receives nothing from those runs: no classifier prompts, no pull request content, no tool calls. The evaluation consists of model calls in a feature that Anthropic runs, and they don't count as governed requests for Inference hooks in Claude Enterprise. That feature is Claude Approvals, which is in beta.